An open-source maintainer named Tomasz uses Claude Code against his GitHub projects. He is happy for GitHub calls that only read to proceed unattended, but he wants a say before any other GitHub call runs. How can his mod tell the two kinds apart?

The answer is a field on the `tool.check` event of a Claude Code mod:

```
e.isReadOnly
```

This field is set when the tool reports the call as read-only. Tomasz's `tool.check` hook can test `e.isReadOnly`, let the call through when it is set, and ask a person about the others. The claude.com changelog illustrates the feature with this same case: hook code in which `tool.check` lets read-only GitHub calls through and asks a person about the rest. The flag reflects the tool's own report of the call.